Three AWS values are exported in Fatima's terminal: an access key ID, a secret access key and a session token. She administers cloud accounts for a hospitality chain and wants to check which booking agents are currently active. Her curl command has a place for the first two values, and the third is left over.

The third value travels in a header. The curl example for List Sessions on Claude Platform on AWS passes the AWS session token like this:

```bash
-H "x-amz-security-token: $AWS_SESSION_TOKEN"
```

List Sessions is the beta Claude API endpoint `GET /v1/sessions`, which lists Managed Agents sessions. The AWS session token is an AWS credential and is a different thing from the sessions being listed. Fatima keeps the key pair in `--user "$AWS_ACCESS_KEY_ID:$AWS_SECRET_ACCESS_KEY"`, signs with `--aws-sigv4 "aws:amz:$AWS_REGION:aws-external-anthropic"`, and adds the `x-amz-security-token` header to the same request.